# Decision guide: who can answer when an MCP server needs input in Claude Code

A Model Context Protocol (MCP) server can involve the user in two different ways, and Claude Code treats automation differently for each.

- **Required approval:** the server sets `_meta["anthropic/requiresUserInteraction"]` to `true` on a tool in `tools/list`, and a person must answer that tool's permission prompt.
- **Elicitation:** the server requests structured input mid-task, and Claude Code shows a dialog and returns the response.

**Do you want elicitation requests handled with no dialog?** Use the `Elicitation` hook, which responds to them automatically.

**Do you plan to approve a flagged tool through `--permission-prompt-tool` in non-interactive mode?** That doesn't work. The prompt has to reach a person, so the prompt tool's `allow` becomes a deny with this message:

```
MCP tool requires user interaction; not supported via --permission-prompt-tool
```

**Are you building an application on the Agent SDK?** The `canUseTool` callback is given calls to flagged tools and is able to approve them. This is allowed on the expectation that your application displays each such call to a user, so plan for that display.

**Will users approve from Remote Control or an Agent SDK application with one-tap approval?** Both surfaces normally offer a single tap for tool calls. Claude Code removes that shortcut for a flagged tool and shows the tool's full permission prompt, which the person then answers.